**Prompt caching as a cost lever on the Claude API**

Prompt caching addresses the workload in which an identical system prompt and identical tool definitions are billed again on each call. The recommended order begins with automatic caching. An explicit breakpoint, a marker placed on the static prefix of the request, is added afterward in two situations: when many independent conversations share that prefix, or when the layers of the prefix change at different rates.